A teacher asked Claude in claude.ai for an interactive quiz interface and wonders why what appeared beside the chat was so simple. That panel holds an artifact: interactive, editable content, like code or a document, that Claude creates and displays alongside the chat. Anthropic's November 12, 2025 article "Improving frontend design through Skills" described an architectural constraint behind such results. At that time, when asked to create a frontend, Claude by default built a single HTML file with CSS and JS. It did so because frontends must be single HTML files to render properly as artifacts. Anthropic said this default behavior limited the quality of frontend artifacts in claude.ai, and treated it as a problem separate from design taste. Its response was the web-artifacts-builder skill, which guides Claude to work in multiple files and then bundle them into one.